Top-level `system` is where a Claude API request keeps a system prompt that should hold from the opening turn of the conversation. It is a sibling of `model` and `messages`, not an item inside the message list. Starting the list with `{"role": "system", ...}` is no substitute, since such an entry is not allowed as `messages[0]`. In the Anthropic Python SDK:

```python
response = client.messages.create(
    model="claude-opus-5-6",
    max_tokens=16000,
    system="You are a helpful coding assistant. Always provide examples in Python.",
    messages=[{"role": "user", "content": "How do I read a JSON file?"}],
)
```